Deciding how long an uploaded file should last on Claude Platform has to happen at upload time, because the setting is fixed from then on. For a draft needed over two hours, the Python code (Anthropic SDK 0.124.0 or later, no beta header) is:

```python
import anthropic
from pathlib import Path

client = anthropic.Anthropic()
draft = client.files.upload(
    file=Path("draft.pdf"),
    expires_in_seconds=7200,
)
```

The 7,200 seconds are measured from the upload. This Files API parameter, `expires_in_seconds`, makes the file temporary, though it does not act as a guarantee of deletion.